**Stepped and ramped load in the MCP Inspector**

Stepped and ramped load is a load-testing mode of the MCP Inspector, the tool for calling and testing Model Context Protocol servers. It divides one run into consecutive stages, each at a higher load level than the one before, and reports a separate summary row for every stage. A run at a single concurrency or a single rate describes the server at that one level only. Comparing the rows of a stepped run shows the level at which latency or errors begin to climb.